**How to handle an incoming NDA with Anthropic's Legal Productivity Plugin**

The Legal Productivity Plugin, kept in the `legal/` folder of the anthropics/knowledge-work-plugins repository on GitHub, is built for in-house legal teams. It is designed primarily for Cowork and also works in Claude Code. Two of its commands deal with non-disclosure agreements (NDAs).

*When the NDA comes from a new prospect*

1. The sales team forwards the NDA to counsel.
2. Counsel runs the pre-screening command and either pastes the text or uploads the file:

```
/triage-nda
```

3. The plugin compares the NDA with standard criteria and places it in one of three categories. GREEN stands for standard approval, and the document is routed for signature. YELLOW means there are specific issues for counsel to review. RED marks significant issues, and the NDA needs full counsel review.
4. Counsel approves a GREEN NDA directly. With a YELLOW or RED result, the next job is to address the issues that were flagged.

*When the other party is already a vendor*

A business team may ask about a new engagement with a company that already has agreements in place. In that case counsel checks what is on file:

```
/vendor-check [vendor name]
```

The command looks across the team's connected systems for the status of existing agreements. Its report covers NDAs, MSAs (master services agreements), DPAs (data processing agreements), expiration dates and key terms. From that report counsel can tell whether a new NDA is needed or whether the work can go ahead under existing terms.

The plugin's README warns that it assists with legal workflows but does not provide legal advice, and that licensed attorneys should review AI-generated analysis before anyone relies on it for legal decisions.